**Q: where do I pick how Claude Code sandboxes shell commands? is there a menu for it?**

There is. Type this in a Claude Code session:

```
/sandbox
```

The command opens the sandbox panel, and that panel is where you select a mode for the sandboxed Bash tool. That tool is the sandbox built into Claude Code, and it limits the filesystem and network reach of Bash, PowerShell, and Monitor tool commands. Auto-allow mode is the one to start with if you want fewer permission prompts outside auto mode on your own machine. Native Windows isn't supported, so use WSL2, a container, or a VM there.